Before picking a model for his private chats with Claude in Slack, a finance analyst named Marcus messages IT each time to ask whether the choice is approved. He worries that the dropdown shows everything that exists and that he might select something his company has ruled out.

He can skip the message. In Claude Tag, available on Team and Enterprise plans, every model list shown in Slack is already filtered to the models the organization allows. This holds for both kinds of list: the direct message selector and the models Claude offers to switch to.

The selector sits in the Claude app's **Home** tab in Slack and appears when model selection is enabled for the organization. Marcus picks a model there, and new one-to-one direct message conversations use it. A conversation already underway keeps its model until he asks Claude to switch in that conversation.